**Q: Some of my Managed Agents session creation spans have the agent's work nested under them and others don't. What decides that?**

The `initial_events` field of the create request decides it. When it is non-empty, the Claude API's `anthropic.sessions.create` OpenTelemetry span has as children the `anthropic.session.turn` span for the first turn and for any retry of that turn. A turn is the work that the agent does on a session thread for one trigger. Without initial events, no turn span appears there. MCP client spans, of kind `CLIENT`, are also children of the API span. If you start from the Anthropic SDK's `anthropic.sessions.create` span, go one level down: its child is the API span for that request.